The Sunset Boulevard theme, part of the theme-factory skill in Anthropic's anthropics/skills repository, has a palette of four colors, each with a name and a hex code:

- Burnt Orange: `#e76f51`
- Coral: `#f4a261`
- Warm Sand: `#e9c46a`
- Deep Purple: `#264653`

This palette belongs to a theme described as warm, vibrant and inspired by golden hour sunsets.